The reg-feed-watcher source catalog in Anthropic's claude-for-legal regulatory-legal plugin gives a procedure for adding a regulatory source that it does not already list. Step one is to find a feed URL by trying `/rss`, `/feed` or `/news.rss`, or by viewing the page source for this tag:

```html
<link rel="alternate" type="application/rss+xml">
```

Step two is to validate that the URL returns XML or JSON, either in a browser or with `curl`.